Omar leads the payments engineers at an online marketplace. The company's Engineering group in Claude Enterprise has wide connector access, and Omar wants his team to hold only the few connectors it needs. His first idea is to leave them in Engineering and layer a stricter group on top.

That won't work, because of the union rule: a member of several groups gets everything that any of those groups' roles grants, and a narrower group cannot remove a broader group's permission. To hold a tighter boundary in Claude Enterprise, put the restricted members in their own dedicated group with its own role, and keep them out of the broad group that carries the sensitive permission. Omar's administrator creates a `payments-eng` group with its own custom role, and the payments engineers sit there rather than in Engineering, so they don't inherit its connector access.